**An older workspace keeps its history under Anthropic's key**

Picture a Claude Platform workspace that has been in use for months. Bringing in a customer's Google Cloud KMS key will not shift what it already holds, since anything stored beforehand stays under Anthropic's key. Starting with a fresh workspace avoids this split, so a new one is preferred. A data-retaining workspace is required in either case. These are the workspace conditions for customer-managed encryption keys (CMEK) on Claude Platform.